**How do I change whether Claude stops and asks me before doing things? I use both my laptop and my iPhone.**

The setting is called **Permission mode**, and in unified Claude (chat and Cowork in one conversation) it controls when Claude asks you before it acts. Where you find it depends on the device:

* **Web or desktop**: click **Manual** or **Auto** at the bottom of the message box.
* **iOS and Android**: tap **+**, then **Permission**. If you don't see it right away, it may be under **More**.

In Auto, Claude keeps working without stopping to ask about each step. In Manual, it asks before using new tools or opening new sites. On your iPhone, the two modes are labeled **Automatically approve** and **Manually approve**.